**How to pick the AWS keys for Claude Desktop on 3P**

Claude Desktop on 3P (third-party) has two distinct families of AWS-related Connection keys. These steps sort out which identifiers belong in a configuration.

1. **Identify the family.** Bedrock settings begin with `inferenceBedrock`. A separate set begins with `inferenceAnthropicAws`: `inferenceAnthropicAwsRegion` (Workspace region), `inferenceAnthropicAwsWorkspaceId` (Workspace ID) and `inferenceAnthropicAwsApiKey` (AWS API key). Those three are their own keys, so the workspace region and the Bedrock region have different identifiers.

2. **For Bedrock, choose the service settings.** The AWS region goes in `inferenceBedrockRegion`, the Bedrock base URL in `inferenceBedrockBaseUrl`, and the Bedrock service tier in `inferenceBedrockServiceTier`.

3. **Find the keys for your AWS credentials and tooling.** An AWS bearer token goes in `inferenceBedrockBearerToken`. The AWS profile name goes in `inferenceBedrockProfile`, the AWS config directory in `inferenceBedrockAwsDir`, and the AWS CLI path in `inferenceBedrockAwsCliPath`.

4. **For AWS SSO (single sign-on), use the four `inferenceBedrockSso` keys.** They are `inferenceBedrockSsoStartUrl` (AWS SSO start URL), `inferenceBedrockSsoRegion` (AWS SSO region), `inferenceBedrockSsoAccountId` (AWS SSO account ID) and `inferenceBedrockSsoRoleName` (AWS SSO role name). The SSO region has its own key, apart from `inferenceBedrockRegion`.

5. **Deliver the values.** These are managed-configuration keys. Unless a label in a key's entry says otherwise, each one can be placed in an MDM (mobile device management) profile, written to the local configuration file, or returned from a bootstrap server.